**Q: Designing partial credit for a multi-step Claude API agent eval. Any trap in docking points for mistakes along the way?**

The trap is making a degenerate policy optimal, meaning a strategy that scores best without solving the task. When the penalties for trying and stumbling outweigh the reward for succeeding, "do nothing" wins. Suppose finishing earns 5 points and each misstep costs 2. An agent that succeeds after three missteps ends at -1, while an agent that never acts sits at 0 and ranks higher.

Check both the penalties and the partial credit for this. Work out what inaction scores under your scheme, compare it with a realistic imperfect success, and adjust the weights if inaction or another degenerate policy comes out on top.